A bookkeeping startup has agent sessions started by a deployment, and wants none of them to cost more than $20. Its current workaround is a script that polls spend and tries to stop expensive runs in time.

Claude Managed Agents (beta) can enforce the limit itself. A deployment accepts the same `budget` object that a session does, either when the deployment is created or when it is updated:

```json
{
  "budget": {
    "type": "limit",
    "max_list_cost": { "amount": "2000", "currency": "USD" }
  }
}
```

The `type` is always `"limit"`. Inside `max_list_cost`, the `amount` is a string holding a whole number of US cents, so `"2000"` means $20, not $2,000. Each session the deployment starts receives this cap, and the platform stops issuing new model requests once that session's cost at public list rates reaches it.